**Passing the API key and marking the body as JSON for a Claude Tag credential change**

A request that edits a Claude Tag Bundle credential identifies its caller and states the format of its payload. In the Claude API's example for this beta operation, the API key is sent as a bearer token and the payload is labeled as JSON. Two headers do this work:

```
Authorization: Bearer $ANTHROPIC_API_KEY
Content-Type: application/json
```

The operation is Update Bundle Credential, and the credential that it modifies is a secret that the Bundle holds for an outside service.